**Constructing a user interrupt event with an empty struct in Go**

A user interrupt event for beta Managed Agents is built in Claude Go SDK v2 by pointing the union's field at an empty struct:

```go
anthropic.BetaManagedAgentsEventParamsUnion{
	OfUserInterrupt: &anthropic.BetaManagedAgentsUserInterruptEventParams{},
}
```

No helper function exists for this in v2, the release line for API version `2026-10-21`. Once the type argument went away, the helper had nothing left to accept, so `BetaManagedAgentsEventParamsOfUserInterrupt` was removed. The same pattern replaces `BetaOutputBehaviorParamOfCreateNew`, `BetaManagedAgentsCredentialNetworkingParamsOfUnrestricted`, and `BetaManagedAgentsMultiagentRosterEntryParamsOfBetaManagedAgentsMultiagentSelfs`.